**How many points each urgency signal earns**

Several signals combine into one number in the email-agent demo's urgency-detecting listener (`anthropics/claude-agent-sdk-demos`). In the subject, "critical" earns 4 points, "urgent" and "asap" 3 each, and "important" and "deadline" 2 each. In the body, "immediately" and "by end of day" earn 2 each, while "urgent" and "deadline" earn 1 each. A sender containing `ceo@` adds 3 and `boss@` adds 2. Mail sent less than an hour ago gains 1. The TypeScript helper doing this sum is `calculateUrgency(email)` in `smart-urgent-detector.ts`, and it ends by limiting the result.

```typescript
return Math.min(score, 10);
```